An astronomy club's agent asks the club's software to stack a night's telescope exposures, a job that runs for a long while. Partway through, the connection that delivers agent events simply finishes. No exception is raised, the logs are clean, and the developer's program treats the work as complete.

This happens with Claude Managed Agents sessions created with async tools, the setting that lets an agent continue while tool calls run. During one long call, several minutes can pass with no event, and the server can then end the event stream with no error. Error handling alone will not catch it.

The end of the stream says nothing about whether the turn is over. That is decided by `session.status_idle` events: the client keeps reading at `requires_action` and stops at any other idle. If the stream closes before such a stop, the program reconnects and reads the session's history for missed events.